**sentry-autofix: local tools and Anthropic auth**

The sentry-autofix quickstart, a Claude Managed Agents app in anthropics/claude-quickstarts, needs Claude Code for its guided setup, Node 22.9 or later, the `ant` CLI 1.34 or later, and `jq`. It also needs Anthropic auth, which can come from running `ant auth login` once or from an API key from platform.claude.com placed in `.env` as `ANTHROPIC_API_KEY`.

```bash
brew install anthropics/tap/ant
ant auth login   # or put ANTHROPIC_API_KEY in .env (cp .env.example .env)
```